With `clear_at_least`, tool result clearing on the Claude API becomes conditional on size. Each time the `clear_tool_uses_20250919` strategy activates, it must clear at least the specified number of tokens, and if the API can't reach that amount, the strategy isn't applied. The option has no default value. It helps determine whether clearing is worth breaking your prompt cache. Context editing is in beta and uses the header `context-management-2025-06-27`.

```json
{
  "type": "clear_tool_uses_20250919",
  "clear_at_least": {"type": "input_tokens", "value": 5000}
}
```